**Test plan for a hand-written Resumable Messages loop**

These cases cover client code that continues paused turns on the Claude API without an SDK helper. Resumable Messages is the beta feature (header `resumption-2026-10-08`) that finishes one assistant turn over several requests by passing a resumption token from a paused response to the next request.

**Case 1: the token is read from the right field.** Feed the client a paused response whose `stop_details.resumption` has the type `available`. The client should take the token from there. That token stands for the block that was left incomplete.

**Case 2: unfinished output stays out of the next request.** Use a response with a finished `thinking` block in `content` and an `incomplete_text` item in `incomplete_content`. Assert that the outgoing request contains the `thinking` block and nothing from `incomplete_content`. The API replays incomplete blocks itself on resume.

**Case 3: the resuming request has the right form.** It should be the original request, plus an assistant message holding the complete blocks, with the token placed in `resumption`.

**Case 4: a second pause.** Have the resuming request pause as well. The client should add the newly completed blocks and send the new token.

**Case 5: the loop stops.** A `stop_reason` of `end_turn` marks the turn as finished, so no further resuming request should go out.

**Case 6: assembly.** Let response 1 complete a `thinking` block and stop at `max_tokens` inside text. Response 2 then delivers the `text` block whole, with both the earlier output and the new output. The assembled turn must be the `thinking` block from response 1 and the `text` block from response 2.